**Twelve testers, two apps, and some emails typed in capitals. Will the Linked billing test list cope?**

Capitals are fine, but twelve people won't fit on one list. In the Linked billing beta on Claude Platform, an app's **Test users** list holds up to 10 people. Each app has its own list, so your two apps have 10 places apiece, and a person who tests both must be on both lists.

Addresses are compared with the Claude account's address exactly, ignoring only letter case. `Name@example.com` therefore matches an account registered as `name@example.com`. A tagged variant doesn't: `name+test@example.com` is a different address from `name@example.com`.